Anyone worried about a person who claims to be selling Anthropic stock, or who markets access to Anthropic equity, can raise the concern with Anthropic directly by email. Messages on other subjects do not belong there, because monitoring covers stock-related inquiries only. The channel is Anthropic's email inbox for stock inquiries, listed in its Help Center article about unauthorized stock sales and investment scams.